The Pipe17 connector gives Claude tools for looking up orders, fulfillments and shipping in Pipe17, an order management system for brands and third-party logistics providers. Its Claude marketplace listing names these tools in that group:

```
get-order
get-orders
get-order-by-external-id
get-order-routing
get-fulfillment
get-fulfillments
get-fulfillments-by-order
get-shipments-by-order
get-shipping-request
```

Each of these lookup tool names starts with `get-`.